`/plugin install` gained two forms in the Claude Code extension for VS Code in version 2.1.353. Each one opens the named plugin's install step:

```
/plugin install <plugin>@<marketplace>
/plugin install <plugin> --marketplace <source>
```

The release also changed the extension's "Anthropic Console" sign-in, which no longer creates an API key on most setups. Choosing "Anthropic Console (API key)" creates one.